**Context and planning among the habits of Claude Code Level 1**

Anthropic organizes its workshop "Claude Code, Level 1: From Ticket to Pull Request" around five habits, which it says make Claude Code work on any codebase. The workshop takes them one topic at a time. In Anthropic's wording they are: "set the context first with a CLAUDE.md, manage your context, plan before you build, turn what you repeat into a skill, and let subagents and hooks check the work."

The first two habits both concern context, but the workshop gives them separate steps. Setting the context ends with a CLAUDE.md that carries the team's standards. Managing context is a different exercise with two parts. Attendees see what fills the context window, and they choose the model and the effort that are right for the work.

The third habit, planning before building, is practiced in a step named "Plan, then build." The order of actions is in the name. Agreement on the change comes first and is reached in plan mode. Once the change is agreed, the attendee lets Claude Code build it and run the tests.

Repetition and checking are the subjects of the last two habits. Work that a person repeats is turned into a skill, and in the workshop that skill covers the team's pull request format. Checking is given to subagents and hooks, which in the workshop means a subagent that reviews against the attendee's standards and a hook that blocks a bad push.